**The shape of the `routes` block**

The `routes` block in `config/mcp-proxy.yaml` is a flat map: each key is a subdomain and each value is an upstream URL. It is not a list. In the Docker Compose deployment of MCP tunnels on Claude Platform (research preview), the reference config has one entry, which directs the `echo` subdomain to the sample MCP server. Swap that entry for your own routes, or keep it and add more.

```yaml
routes:
  echo: http://hello-mcp:9000
```